**Which field holds which token count**

Input tokens in a Claude usage report are separated by how they met the cache: `uncached_input_tokens`, `cache_read_input_tokens`, and `cache_creation`, which contains `ephemeral_1h_input_tokens` and `ephemeral_5m_input_tokens`. Generated tokens are in `output_tokens`, and the count across all token types is in `total_tokens`. Two fields count activity instead of tokens, namely `requests` and `server_tool_use.web_search_requests`. The Claude API's beta Get Token Usage By Dimension endpoint (`GET /v1/organizations/analytics/usage`) places all of them in each row's `usage` object.